# Keel: Building and Backtesting Hyperliquid Strategies with Claude

Keel is a plugin listed in the Claude marketplace at claude.com/marketplace/plugins/keel. It turns trading ideas into systematic strategies for Hyperliquid crypto perpetual futures, usually shortened to "perps." A systematic strategy follows defined rules, and a backtest runs those rules over past market data to see how they would have performed.

Keel's listing describes a conversational way of working. After connecting Keel to Claude, the user describes a strategy. Claude assembles it from Keel's strategy components, backtests it on real Hyperliquid history, and explains the results. The backtest includes fees and slippage, the gap between the price expected for a trade and the price at which it fills.

The listing names these things a user can do with Keel in Claude:

- build strategies, and edit them, by describing them
- backtest strategies and compare runs side by side
- start from a verified strategy in the Keel library
- keep notes on strategies and share a result by link
- see how the strategies the user runs in Keel are doing

Keel states a limit on what these results mean. In the listing's words, "Keel measures the strategies you design." It does not give investment advice or recommendations, and backtest results do not predict future returns. A backtest reports how a user's own design fared on past Hyperliquid data, and Keel makes no claim that the design will perform the same way later.